**Q: Our team gave me a service account key that covers the whole organization rather than one workspace. How do I tell the `ant` CLI which workspace a Claude API call should run in? Can I use the workspace's name?**

Use its ID, because the value must be a `wrkspc_...` ID. With a personal or service account key scoped to the organization, you specify the workspace in one of two ways. You can set the `ANTHROPIC_WORKSPACE_ID` environment variable, which the CLI reads automatically, or pass the `--workspace-id` flag:

```bash
ant messages create \
  --workspace-id wrkspc_01... \
  --model claude-opus-5-6 \
  --max-tokens 1024 \
  --message '{role: user, content: "Hello, Claude"}'
```

That command sends a message to `claude-opus-5-6` in the workspace you named.